A metrology specialist reviewing a defect investigation wants to trace each number back to its calculation. She has seen reports where one page gives a reading as one multiple of a limit and a later page gives another.

The `inspection-to-capa` skill in Claude for Manufacturing requires a figures block inside the evidence appendix. Every measurement, control limit, ratio and count that the chain states is printed from the computation and listed with it. The prose then quotes the block.

The rule exists because the chain has two member skills, `ncr-writeup` and `root-cause-capa`. When both do the same arithmetic, they must not arrive at two different multiples of the same limit. The specialist can check any number in the text against its entry in the block.